When a nonprofit's executive director (ED), board or counsel wants to check how Claude handles the organization's data, there are public pages they can consult. Links to those pages accompany written data-handling answers for Team and Enterprise in an Anthropic session aimed at the admin who manages Claude settings. That session is the webinar "Claude for Nonprofits: An Admin's Guide to Data Handling and AI Policy".